Unlimited spending and zero spending beyond included usage are opposite situations, and the Claude Enterprise Spend Limits API encodes them differently. No cap at all is written as `null`. Included usage only is written as `"0"`, and a report of members approaching their limit should count such a member as having reached it. For instance, among three members capped at `null`, `"0"` and `"75000"`, the second is at-limit regardless of any ratio. These values appear in the `amount` field, beside `period_to_date_spend`, on each row from `GET /v1/organizations/spend_limits/effective`.